A developer is drafting a tutorial on building a board-game rules helper with Claude. A sidebar sums up the PDF-reading feature in a few lines, and one draft line reads: "Data retention: zero, no exceptions."

The line overstates things. For zero data retention (ZDR), PDF support on Claude Platform is listed as eligible, and that listing comes with a note: restrictions apply to Covered Models. Eligibility and the caveat belong together.

An accurate sidebar entry would be: "PDF support is ZDR eligible; Covered Models are subject to restrictions." All active Claude models can process PDFs, but that is a separate matter from ZDR terms. The tutorial should tell readers to check whether their chosen model is one of the Covered Models, and what the restrictions are, instead of treating eligibility as unconditional.